A snippet copied from an old internal wiki gives a birdwatching identification app its first Claude API call. It caps reasoning with `thinking: { type: "enabled", budget_tokens: 4000 }`, and every attempt against Claude Opus 5.6 ends in a 400.

The culprit is `budget_tokens`, a fixed token allowance for thinking. It is removed on Fable / Mythos 5/5.1/5.2, Opus 4.7 and later, and Sonnet 5 and later, and sending it to any of them returns a 400. Claude Haiku 5.5 rejects it the same way. Trying a different number does not help. These models use adaptive thinking instead, which takes no budget, so the TypeScript call becomes:

```typescript
const response = await client.messages.create({
  model: "claude-opus-5-6",
  max_tokens: 16000,
  thinking: { type: "adaptive" },
  messages: [{ role: "user", content: "Small, brown, streaked chest, seen in reeds. What is it?" }],
});
```

On Claude Opus 5.6, depth is then adjusted with `output_config.effort`.